**Worked example: a home renovation project in Cove**

Designing home renovations is one of the uses that co-founder Stephen Chau named for Cove, the visual AI workspace, along with planning kids' birthday parties, building exercise and meal plans, working on business plans and finding sales prospects. The steps below follow an illustrative renovation session, using the model roles described in Cove's case study on claude.com.

1. **Start the project.** The user asks for help planning a kitchen renovation. Claude 3.5 Sonnet, which interpreted user input and decided how to respond, was the model that analyzed a new request and determined the initial cards, content and other visual elements needed.
2. **Read the cards.** The session has no single chat thread. The AI streams its answers into the workspace as cards.
3. **Add material.** The user adds an image of the room and a PDF. Cards can also contain text, tables and webpages, and each element becomes shared context between the user and the AI.
4. **Edit a table.** The user changes a table of materials by hand. Claude 3 Haiku supplied contextual suggestions and low-latency responses for dynamic interface updates, so at this point it might suggest adding relevant columns or expanding certain points.
5. **Request a change.** All workspace content can be edited by either party. Cove's AI can make a precise edit without re-streaming the whole answer. Editing items and generating new content were jobs of Claude 3.5 Sonnet.
6. **Continue.** Cove suggests many possible next steps at every step, and the user picks one.